**Q: My success check for structured outputs on Claude Sonnet 5.5 is just "does the text parse as JSON?" That's enough, right?**

It misses one case. Check `stop_reason` as well, and count any response where it equals `"max_tokens"` as failed, even when the text holds valid JSON. Retry those requests.

Here's why the case comes up. With structured outputs, where the response text is JSON matching your schema, Claude Sonnet 5.5 occasionally keeps thinking until it hits the `max_tokens` limit. That happens at `low` and `medium` effort. At `high` effort and above it almost never occurs, though the rule for handling such a response stays the same.

In Python, given the response's stop reason:

```python
def should_retry(stop_reason):
    return stop_reason == "max_tokens"
```